**Q: Basic Docs plugin for Claude: free, no signup, correct? And what happens to my answers and files?**

A: Correct on both points, according to the plugin's Claude marketplace listing, which ends with the words "Free, no account." On your data, the listing makes two statements. The answers you give while filling out a government form stay in the link that Basic Docs provides, which is the link you use to check, sign and download the PDF. A PDF that you send is deleted after 24 hours.